**Q: My understanding is that pdf-lib only runs in the browser and only makes brand-new PDFs. Correct?**

Neither part is correct. Anthropic's PDF skill reference in the anthropics/skills repository describes pdf-lib as a JavaScript library for creating and modifying PDF documents in any JavaScript environment. It edits existing files as well as building new ones, and the examples read and write files with the `fs` module. The library is under the MIT license. A typical import brings in the document class, a color helper and the standard fonts:

```javascript
import { PDFDocument, rgb, StandardFonts } from 'pdf-lib';
```

The examples cover loading and changing a PDF, creating one from scratch, and merging pages from several documents.